"No alarm went off, so how could we have seen it coming?" A reliability engineer hears this from a supervisor after a conveyor drive fails, and he suspects the sensor readings held a warning anyway.

The breakdown-diagnosis skill in Anthropic's Claude for Manufacturing plugin is written for that suspicion. It has Claude pull a sensor window, meaning the readings from a configurable period before the failure, and read excursions, trends and step changes, not just threshold breaches. A reading can be moving toward failure without ever reaching its limit. The skill's own illustration is a vibration reading that climbed for six hours without ever crossing its alarm limit, which it calls "a bearing failing in plain sight." For the engineer's conveyor, the shape of the readings before the stop matters alongside whether any limit was crossed.